**Color and complex shapes in slack-gif-creator**

slack-gif-creator, a skill Anthropic publishes in anthropics/skills for animated Slack GIFs, advises vibrant, complementary colors and added contrast: dark outlines on light shapes, light outlines on dark shapes. For complex shapes such as hearts and snowflakes it gives three pointers. Use combinations of polygons and ellipses, calculate points carefully for symmetry, and add details, such as a highlight curve on a heart or intricate branches on a snowflake.